The NIH/FDA protocol template in Anthropic's Clinical Trial Protocol skill addresses participant retention in Section 5.5 with a conditional suggestion. If the study requires long-term participation, the writer describes the procedures that will be used to enhance retention. The template gives three examples of such procedures: multiple methods for contacting participants, visit reminders, and incentives for visit attendance. The description can go in Section 5.5 or in the manual of procedures (MOP).